**Putting a dream's output store to use**

After Dreaming, the batch job that consolidates transcripts, has produced a new store, an agent session that is already running cannot be switched over to it. The way to adopt the new memories is to start another session and name the dream's output store rather than the previous one. Anthropic's "Agents that remember" workshop gives the reason: in Claude Managed Agents, memory stores are attached when a session is created.